A developer who needs to know which endpoints the Zoom Contact Center API offers can find an inventory that mirrors Zoom's official API Hub OpenAPI document for that product area. The inventory, which calls itself authoritative, is the file `skills/rest-api/references/contact-center.md`. It ships inside the Zoom plugin, a partner-built plugin for Claude that supports planning, building and debugging Zoom integrations and lives in the knowledge-work-plugins repository that Anthropic hosts on GitHub.